**Printing the storage type after a Python attach**

To link a workspace to an activated customer-owned Google Cloud Storage bucket (Enterprise Frontier Safeguards, in beta) and see which storage type the response holds, pass both IDs and the beta name, then read the returned workspace:

```python
client = anthropic.Anthropic()

workspace = client.beta.organization.workspaces.update(
    "wrkspc_01AbCdEfGhJkLmNpQrStUvWx",
    inference_data_privacy={
        "safeguards_storage": {
            "type": "external",
            "external_storage_id": "estrg_01SDCCSbTxrXDpWc1phhtcfK",
        },
        "human_review": {"type": "disabled"},
    },
    betas=["efs-2026-10-01"],
)

privacy = workspace.inference_data_privacy
if privacy and privacy.safeguards_storage:
    print(f"safeguards_storage: {privacy.safeguards_storage.type}")
```

Objects may not be landing in the bucket yet, since an attach needs time to apply, even though Anthropic's record of the bucket (the External Storage) now has status `active`. The call is the Python SDK's `client.beta.organization.workspaces.update`, part of the Admin API.